A nightly job at a publishing house grabs newly published revisions of the team's Claude-made Artifacts. Lately it crashes on the freshest ones with a "service unavailable" status, and Rafael, who owns the job, patched it to retry in a tight loop.

The status comes from the Compliance API's Artifact version download, `GET /v1/compliance/apps/code/artifacts/{artifact_id}/versions/{version_id}`. A `503` from this endpoint means the content can't be served right now. One example is a version whose upload is still in progress, which matches a request made moments after publishing. Another is an upload that was abandoned.

The correct handling is to retry with backoff, meaning a wait that grows between attempts. Rafael should replace the tight loop with spaced retries on `503`, letting the job continue with other versions while it waits.